Before choosing a model for a podcast-editing assistant, a developer lists one requirement: the app must be able to hand Claude new operator instructions partway through a session, ideally without opting into a beta.

On the Claude API this is a mid-conversation system message, a `{"role": "system", "content": "..."}` entry appended to `messages[]`. No beta header is needed. These models support it:

- Claude Opus 5, Claude Opus 5.6, Claude Opus 5.5 and Claude Opus 4.8
- Claude Fable 5, Claude Fable 5.1 and Claude Fable 5.2
- Claude Mythos 5, Claude Mythos 5.1 and Claude Mythos 5.2
- Claude Sonnet 5.6 and Claude Sonnet 5.5
- Claude Haiku 5.5

Claude Sonnet 5 is the exception to watch, since the feature is not available there and the top-level `system` field is used instead. Support also depends on the platform, so the developer checks both model and platform before committing.